Sofia, a backend developer, notices that Claude Code reports a copy of her company's plugin as not loaded, even though the plugin is working. She wonders whether her install is broken.

Nothing is wrong. Her company, on a Team plan, rolled the plugin out two ways: Claude Code managed settings installed it on her machine, and organization settings on claude.ai put it on her account, from which it synced into her session. Claude Code loads only one plugin for a given name. When both copies are present, the one installed by managed settings is the one that loads, and the copy synced from claude.ai is reported as not loaded. Any developer in a Team or Enterprise organization that uses both rollout routes can end up with this pair of copies.